**Climbing up or stepping down**

A developer at a wedding-planning company is starting two features: a tagger for vendor inquiries and a planner that untangles conflicting schedules across dozens of suppliers. She wonders whether both should begin the same way.

There are two general approaches to picking a starting Claude model, and they travel in opposite directions.

- **Efficiency-first** climbs up. Implement on Claude Haiku 5.5, test thoroughly, evaluate against requirements, and upgrade only if a specific capability gap makes it necessary.
- **Capability-first** steps down. Implement on Claude Opus 5.6, optimize the prompts, evaluate, then try a more efficient model or a lower effort level (effort being the parameter that trades intelligence for speed and cost).

The inquiry tagger is high-volume and straightforward, so it goes efficiency-first. Complex reasoning drives the schedule planner, which goes capability-first.